**Why did my tool receive "New York, NY"?**

Your weather handler logs these arguments although the prompt was just "What's the weather?":

```json
"input": { "location": "New York, NY", "unit": "fahrenheit" }
```

The model supplied them. In Claude API tool use, when a required parameter such as `location` is absent from the prompt, Claude might guess a value, and this is seen particularly with Claude Sonnet models such as Claude Sonnet 5.6. It doesn't happen every time. The guessed values arrive in the `input` field of the `tool_use` block for `get_weather`.